A parent's bedtime story script waits for Claude's entire tale, then prints it letter by letter with small sleeps to imitate typing. The child still stares at an empty screen first.

Streaming in the Claude Messages API makes the effect real, because text is delivered while the response is being produced. In the Anthropic Python SDK, `client.messages.stream()` opens the stream in a `with` block, and `stream.text_stream` yields the text pieces:

```python
client = anthropic.Anthropic()

with client.messages.stream(
    model="claude-opus-5-6",
    messages=[{"role": "user", "content": "Hello"}],
    max_tokens=256,
) as stream:
    for text in stream.text_stream:
        print(text, end="", flush=True)
```

Swapping `"Hello"` for the story prompt completes the change, and the sleeps can go. The `end=""` argument joins the pieces without line breaks, and `flush=True` puts each piece on screen immediately.